Having set up a plant nursery's garden-advice assistant from the terminal, a developer considers making the web app shell out to the same command-line tool whenever a shopper opens a chat.

Claude Managed Agents divides that work by how often things change: CLI for the control plane, SDK for the data plane. The control plane is agents (saved model, prompt and tool configurations) and environments (container templates). These are relatively static and are managed with the `ant` CLI, as version-controlled files synced by `ant apply`. The data plane is sessions, the stateful interactions with an agent. Sessions are dynamic, so the application drives them through the SDK.

Each shopper's chat is a session, which puts it in application code. In Python, using the beta namespace:

```python
session = client.beta.sessions.create(
    agent=AGENT_ID,
    environment_id=ENVIRONMENT_ID,
)
```

`ant` comes out again only when the agent or environment definition changes.